**Q: My RAG bot writes answers that sound sensible but aren't what our docs say. Is that a known problem, or did I break something?**

The same failure appeared in the recorded run of the Claude Cookbook guide "Retrieval augmented generation" (July 2, 2024). Its basic retrieval augmented generation (RAG) pipeline, generating with Claude 3 Haiku, sometimes produced plausible general answers in place of the specific documented facts.

On a question about metrics for evaluating a classification system, the pipeline listed F1 score, consistency, structure, speed and bias/fairness. The reference answer named two other metrics: 95th percentile response time and average cost per classification. The judge, Claude 3.5 Sonnet, called the listed metrics valid but marked the answer incorrect, noting that it mentioned speed only generally and never mentioned cost.